Claude Code usage analytics is a reporting feature that shows an organization how it uses Claude Code. It tracks productivity metrics and adoption patterns across teams. The feature is meant for Claude Console users and for the owners of Team and Enterprise plans, who use it to monitor usage at the level of the whole organization. Individual Pro, Max and Ultra plans do not include it at this time.